**I'm filtering my session stream for `agent.tool_use` and never see advisor calls. Is the advisor not being used?**

It may well be, because that filter can't catch it. In Claude Managed Agents (beta header `managed-agents-2026-04-01`), a consultation with the advisor, the more capable model that the working model calls mid-turn, is not an `agent.tool_use` event. It appears on the primary event stream as the lifecycle of a thread named `anthropic.advisor`, in this order:

```
session.thread_created            agent_name: anthropic.advisor
session.thread_status_running     agent_name: anthropic.advisor
agent.thread_message_received     from_agent_name: anthropic.advisor
session.thread_status_idle        agent_name: anthropic.advisor
session.thread_status_terminated  agent_name: anthropic.advisor
```

The advice itself arrives in the `content` of `agent.thread_message_received`. That event identifies the advisor through `from_agent_name`, while the others use `agent_name`.